A team maintaining an energy monitoring dashboard redeploys its MCP gateway often. They want their release script to halt when the gateway mishandles agent tokens, without someone reading logs each time.

The `check-gateway` command in self-hosted Claude Managed Agents gives a result that a script can use. It sends the gateway valid and invalid agent identity tokens, the short-lived JWTs that name an agent:

```bash
./cma-server check-gateway -config check-gateway.yaml -agent agent_011CYm1BLqPXpQRk5khsSXrs \
  -url https://mcp-gateway.example.com/tickets
```

For every request sent, it prints one line with the gateway's answer. A passing run follows those with a line starting `check-gateway: PASS` and exits with code `0`. A failing run explains what went wrong on a line starting `check-gateway:` and exits with code `1`. Both outcomes share the `check-gateway:` prefix, so the script should branch on the exit code or match `check-gateway: PASS` in full.